"Was it a secret?" is the first question in the trade secret mode of the infringement-triage skill, from Anthropic's ip-legal plugin in the claude-for-legal repository. Claude flags whether the information is not generally known to the public or to others in the industry who can obtain economic value from disclosure. It also flags whether the information has independent economic value, actual or potential, derived from not being generally known. The skill adds that a combination of public elements can be a trade secret, citing *Altavion v. Konica Minolta* and the Restatement view.